A reminder set for 2050-06-27T00:00:00 is the outcome of the multi-tool example in the Claude Academy course "Building with the Claude API". The user had asked for a doctor's appointment reminder 177 days after January 1, 2050. To get there, Claude began with an explanation of the work ahead, calculated June 27, 2050 using `add_duration_to_datetime`, and set the reminder for that day using `set_reminder`. The run illustrates that Claude, used through the Claude API, can make tool calls in sequence when one request involves several tools.